**What breakdown-diagnosis loses without a connector**

`breakdown-diagnosis` is the Claude for Manufacturing skill that ranks likely causes when a machine goes down. It can run with no connector to a CMMS (computerized maintenance management system), but three inputs drop out in that case: live asset records, open maintenance work orders, and the current PM plan, where PM stands for preventive maintenance. The skill lists these three items as what is lost and works from the maintenance export in place of the connector.